**So I spotted two Claude families I haven't used, Fable and Mythos. Are both on Google's managed service, and can anyone just call them?**

Both appear in the model list for Claude Models on Google Cloud (Google managed), each in three versions, but they differ on access. Claude Mythos 5.2, Claude Mythos 5.1 and Claude Mythos 5 are all marked limited availability. The Fable models carry no such label.

On Agent Platform, Claude Fable 5.2 is `claude-fable-5-2`, Claude Fable 5.1 is `claude-fable-5-1`, and Claude Fable 5 is `claude-fable-5`. The Mythos IDs follow the same shape: `claude-mythos-5-2`, `claude-mythos-5-1` and `claude-mythos-5`. None of the six has a date suffix. Model offerings also vary by region, which you can check by searching "Claude" in Google Cloud's Model Garden.